# Troubleshooting content blocks and citations in the Anthropic C# SDK

**The compiler reports CS9174 on `Content`.** The message was written as `Content = [ ... ]` on a `UserMessageParam`. A bare collection expression is not accepted for that property. When a message holds several blocks, whether images, documents, text or search results, name the list type:

```csharp
new UserMessageParam
{
    Content = new List<ContentBlockParam>
    {
        new TextBlockParam { Text = "What color is the grass?" },
    },
}
```

**A loop over citations fails on a null value.** Citations are references from Claude's reply back to the material supplied in the request. A response `TextBlock` that cites nothing has `Citations` set to null, not to an empty list. Supply a fallback in the loop: `foreach (var citation in text.Citations ?? [])`.

**A document has no citations setting.** The feature is switched on separately for each document. Every `DocumentBlockParam` that should be citable needs `Citations = new CitationsConfigParam { Enabled = true }`.

**A citation accessor cannot be found.** Each entry in `TextBlock.Citations` is a `TextCitation`, a union that wraps one of several location types, and its accessor names are not uniform. Three use the singular word: `TryPickCitationCharLocation`, `TryPickCitationPageLocation` and `TryPickCitationContentBlockLocation`. The two that concern search add an s: `TryPickCitationsSearchResultLocation` and `TryPickCitationsWebSearchResultLocation`. Check the spelling of the search accessors first. Switching on `citation.Value` is the other supported way to unwrap the union.